To express gross profit, EBITDA or free cash flow (FCF) as a margin in a peer comparison, each figure is divided by the company's revenue. Written out, the three ratios are `Gross Margin = Gross Profit / Revenue`, `EBITDA Margin = EBITDA / Revenue` and `FCF Margin = Free Cash Flow / Revenue`. These definitions appear among the common ratio formulas of comps-analysis, the comparable company analysis skill that ships in the market-researcher plugin of the anthropics/financial-services repository on GitHub.